A manager at a small furniture importer keeps her schedules, tickets and documents in several separate apps, and she wants to know when her AI assistant gained a way to reach them. The date is May 1, 2025, when Anthropic announced Integrations for the Claude apps, a way to connect apps and tools to Claude.

Two other changes came in the same announcement. Anthropic expanded Claude's Research capability with an advanced mode that searches the web, a user's Google Workspace and their Integrations, and that can work for up to 45 minutes before delivering a report with citations. Anthropic also made web search available globally for all Claude users on paid plans. For the manager, the announcement covered three needs: connecting her work apps, researching across them and searching the open web.